A developer lets Claude Code install tau2-bench, Sierra's agent benchmark, and does not want his secret key showing up in the chat.

`TAU_BENCH_SETUP.md`, the setup guide for Anthropic's "Picking the Right Model" workshop, tells Claude to check first with a one-liner that prints only "set" or "missing":

```bash
python3 -c "import os; print('set' if os.environ.get('ANTHROPIC_API_KEY') else 'missing')"
```

If it prints `set`, Claude is to write the key into `.env` by replacing the placeholder, so the value never reaches the transcript:

```bash
python3 -c "
import os
key = os.environ['ANTHROPIC_API_KEY']
with open('.env') as f: s = f.read()
s = s.replace('ANTHROPIC_API_KEY=<your_key_here>', f'ANTHROPIC_API_KEY={key}')
with open('.env','w') as f: f.write(s)
"
```

If it prints `missing`, the guide has Claude tell the user to open `.env` and replace `<your_key_here>` themselves. Claude is told not to hunt for the key in shell profiles or credential stores.